Extension fallback in Model Context Protocol (MCP) revision `2026-07-28` covers the case where only one of the two parties, client or server, supports an optional extension. The party that supports it MUST take one of two paths: revert to core protocol behavior, or reject the request with an appropriate error. Extensions SHOULD document which fallback behavior they expect.